**Checking and correcting Claude Tag memory**

Claude Tag memory for a Slack channel can be inspected by asking Claude, in that channel, to list everything it has saved:

```text
@Claude what do you remember about this channel?
```

If an entry is wrong or stale, tell Claude to update it or forget it. After correcting an entry, have Claude record the fix. Saying "Update your memory for this channel so this doesn't happen again" turns a one-time fix into a standing one.